What a Claude model receives from Claude Code is an array of integers, never plain text. The conversion happens on the server before anything else: the request's text is cut into pieces, and every piece is matched to its integer in a fixed vocabulary the model was trained with. This first step, explained in Lydia Hallie's "Choosing a Claude model and effort level in Claude Code" (July 7, 2026), is called tokenization.